**The Artifacts row vanished from `/config` in Claude Code. Bug?**

Probably not. Claude Code hides the **Artifacts** row whenever something other than your own user settings is keeping the Artifact tool off. The tool publishes session output as a private web page on claude.ai. Turning the row on in that state would change nothing, so it isn't shown. Possible sources include `"enableArtifact": false` in another settings file, the `CLAUDE_CODE_DISABLE_ARTIFACT` environment variable, or your organization's admin setting.

When the row is visible and you turn it off, Claude Code writes `enableArtifact` to your user settings for you. That is why people seldom edit the key by hand.